**Q: Have any academic groups said how Claude affects their everyday work? I'm curious whether it helps people learn things or only speeds up tasks.**

One customer from an academic research group, quoted on Anthropic's page for the Claude Team plan for scientists, reported both effects. The customer said: "'I figured out how to do [insert X] with Claude' has become a frequent refrain in discussions with my team. Claude is enabling my academic research group to acquire new skills and accomplish analysis tasks far more quickly." The bracketed "[insert X]" is part of the quotation and stands for whatever a team member had worked out how to do. This is one customer's own account of their group's experience.